Getting from a saved email operation to a result in the chat takes five steps in Anthropic's email-agent demo, a local-development application not meant for production. While conversing, the agent reads the actions available to it and finds a template. It then fills in parameters that fit the user's case, producing an action instance. That instance shows up as a button, the user clicks it, and the chat reports success or failure. This sequence is laid out in the action-creator skill, found at `email-agent/agent/.claude/skills/action-creator/SKILL.md` in the anthropics/claude-agent-sdk-demos repository.